Each time someone joins the tax office's organization in Claude for government, Grace moves them by hand to the access level she wants newcomers on.

The setting that replaces this chore is **New members start here**. It makes a seat tier, the bundle of allowed Claude models and spending that a user sits on, the one people start on when they join the organization. It is available for self-managed tiers, which the organization creates, and for Anthropic-managed tiers. Grace, an organization owner, goes to **People > Tiers**, opens the tier, selects the setting, and clicks **Save**. Turning it on for one tier turns it off for any other. She should be careful with a tier that has a seat limit and a mapped group, since turning the setting off there can move provisioned users who are in no mapped group to another tier.